Developers who want in-progress chat messages or other live interaction internals from Zoom Contact Center are steered toward building workflows on the lifecycle events that are available and on finalized engagement data. Near-real-time events should be kept distinct from post-engagement reporting APIs, and expectations should be set early when an in-progress data surface is unavailable. The guidance comes from "Forum-Derived Top Questions (Contact Center)" in the partner-built Zoom plugin for Claude.